# Self-test: true or false on workload authorization grants

These statements concern workload authorization grants (WAG), a by-request beta of Claude Managed Agents on the Claude API that lets an agent call an OAuth-protected MCP server under its own identity.

**1. An agent that reads one person's email should use WAG.**
False. It acts for a specific user, so that user's token belongs in a vault. WAG fits an agent that acts for no one user, such as one that triages all new support tickets.

**2. Your application must fetch an access token before each session.**
False. You set up the `wag` credential once. When a session calls the MCP server, Anthropic signs a grant, a short-lived JWT that identifies the agent and your organization. It trades the grant for an access token at the MCP server's authorization server and calls the MCP server with that token.

**3. Every `wag` credential needs `aud_tenant`.**
False. The field is optional and identifies your account on the authorization server, such as `acme-prod`. Set it when the server requires one, typically because you hold several accounts there.

**4. The Java and PHP SDKs spell `aud_tenant` the same way.**
True. Both use `audTenant`, while C# and Go use `AudTenant`. Those last two also capitalize `scope` as `Scope`.

**5. The C# and Go SDKs spell `mcp_server_url` the same way.**
False. C# has `McpServerUrl` and Go has `MCPServerURL`. Java has `mcpServerUrl` and PHP has `mcpServerURL`.

**6. WAG is generally eligible for zero data retention (ZDR).**
False. It is not eligible, except for self-hosted Managed Agents under Legacy ZDR. Sessions are stateful resources whose transcripts persist until you delete them.